An aquarium-care chatbot, written in TypeScript and untouched for months, gets its packages refreshed by a new maintainer. The call that sends Claude the long species guide now fails:

```text
TypeError: Cannot read properties of undefined (reading 'messages')
```

The message says little about the cause, but the failing line uses an outdated route to prompt caching, the feature that lets the Claude API resume from an already processed prompt prefix. The error typically follows an SDK upgrade or the use of outdated code examples. In the Anthropic TypeScript SDK, prompt caching is available on `client.messages` without the beta prefix.

```typescript
// Outdated
client.beta.promptCaching.messages.create(/* ... */);

// Correct
client.messages.create(/* ... */);
```

The request itself still opts in with `cache_control`, placed at the top level or on individual content blocks.